**Question:** Before writing my own version, is there sample code for the technique where Claude summarizes every document and ranks those summaries for a search query?

**Answer:** Yes. That technique is called summary indexed documents, an advanced retrieval-augmented generation (RAG) method, and the Claude Cookbook summarization recipe devotes a part to it with further details and a code-based example: https://platform.claude.com/cookbook/capabilities-summarization-guide. The same recipe also contains a fully implemented, code-based example of summarizing contracts with Claude, so it covers both the retrieval technique and contract summarization in one place.